**Skills or MCP prompts missing because of a namespace in Claude Code**

An MCP server with working tools but no listed skills or prompts, or a skill folder, command file or workflow command that would not load, could be explained by a naming rule in Claude Code 2.1.282 (September 24, 2026). Renaming the server in the MCP configuration restored its lists. The rule also limited `Skill(anthropic-skills:*)` and `Skill(claude-ai:*)` allow rules to skills synced from claude.ai. It was the reservation of the names `anthropic-skills` and `claude-ai`. One day later, 2.1.283 (September 25, 2026) undid it for `claude-ai`.